**Saving tokens and avoiding rate limits when running the Claude Cookbook RAG notebook**

If token usage matters to you, consider skipping the step that grades 100 generated answers one after another. Running it in full is slow, at about 4 to 6 seconds per question in the recorded run, and depending on your usage tier you may come up against rate limits. Progress appears as checkpoint lines with the accuracy so far:

```
Processed 80/100 questions. Current Accuracy: 0.7750
Processed 90/100 questions. Current Accuracy: 0.8000
```

That step is the end-to-end evaluation in the Claude Cookbook's "Retrieval augmented generation" (RAG) guide, published July 2, 2024.